# Design note: integrating an internal tool with the Claude Code `/fire` endpoint

**Goal.** An internal tool should start a Claude Code cloud scheduled task, formerly a routine, on demand and show engineers where to follow the run. The task's API trigger provides a `/fire` endpoint that accepts a POST with the task's bearer token.

**Which surface this is.** The URL begins with `https://api.anthropic.com/v1/claude_code/routines/`, but the endpoint does not belong to the Claude Platform API surface. Only claude.ai users can use it, so the design treats it as a separate integration.

**What comes back.** A successful request returns a JSON body with three fields:

| Field | Example value |
| :- | :- |
| `type` | `routine_fire` |
| `claude_code_session_id` | `session_01HJKLMNOPQRSTUVWXYZ` |
| `claude_code_session_url` | `https://claude.ai/code/session_01HJKLMNOPQRSTUVWXYZ` |

The tool records the session ID and displays the session URL as a link. An engineer who opens that link in a browser can follow the run live, look over its changes, or take up the conversation manually.

**Stability.** The feature is in research preview, and the endpoint ships under the beta header `experimental-cc-routine-2026-04-01`, sent as `anthropic-beta`. During the preview, token semantics, rate limits and the shapes of requests and responses may all change. A breaking change is released behind a new dated version of the header. The two most recent previous versions keep working so that callers have time to migrate.

**Decision.** The header value lives in a single configuration setting, and one small function reads the response. Moving to a newer dated header then touches only those two places.